When a Model Context Protocol (MCP) server produced errors in Claude Code, a user could get more information about them through a dedicated mode that arrived on April 2, 2025. Claude Code 0.2.31 called it MCP debug mode. It was switched on at run time by passing a command-line flag, and that flag was `--mcp-debug`.